`CLAUDE_CONFIG_DIR` is the environment variable that makes Claude Code write `.claude.json` inside a mounted volume in a dev container. Mount a named volume at `~/.claude` and give the variable the same path, and authentication and settings survive rebuilds. This `devcontainer.json` fragment is for a container whose `remoteUser` is `node`:

```json
"mounts": [
  "source=claude-code-config,target=/home/node/.claude,type=volume"
],
"containerEnv": {
  "CLAUDE_CONFIG_DIR": "/home/node/.claude"
}
```

Change `/home/node` to the home directory of your own `remoteUser`. If the file already has a `containerEnv` object, put `CLAUDE_CONFIG_DIR` in it instead of adding a second one.